**Why the SDK sent an API key instead of the admin token**

An Anthropic SDK in any language picks the API key whenever both an API key and an access token are set in the environment. That precedence matters for Enterprise Frontier Safeguards (beta), whose customer-owned storage setup calls to the Admin API require an `org:admin` access token. To make the SDK send the token, clear `ANTHROPIC_API_KEY` from the environment and put the token in `ANTHROPIC_AUTH_TOKEN`.